**`@anthropic-ai/bedrock-sdk` for TypeScript**

`@anthropic-ai/bedrock-sdk` is the package whose default export, `AnthropicBedrock`, calls Claude on Amazon Bedrock from TypeScript. The constructor takes AWS keys and a region, and `client.messages.create` sends the request. The example uses Claude Opus 4.6. For models numbered 4.6 or lower, install `npm install @anthropic-ai/bedrock-sdk@0`, because they don't support the latest SDK's default API version, `2026-10-21`, on Bedrock.

```typescript
import AnthropicBedrock from "@anthropic-ai/bedrock-sdk";

const client = new AnthropicBedrock({
  awsAccessKey: "<access key>",
  awsSecretKey: "<secret key>",
  awsSessionToken: "<session_token>",
  awsRegion: "us-west-2"
});

const message = await client.messages.create({
  model: "global.anthropic.claude-opus-4-6-v1",
  max_tokens: 256,
  messages: [{ role: "user", content: "Hello, world" }]
});
console.log(message);
```